Minimal thinking on Claude Sonnet 5.5 comes with an effort ceiling. The model's lowest thinking setting, which removes thinking at the start of a reply, can be used only at `high` effort or lower; the Claude API answers with a 400 error if effort is `xhigh` or `max`. Any integration running with thinking off today is meant to switch to this setting, which is requested with `thinking: {"type": "between_tools"}`.